**When Claude Code 2.1.247 turned analytics off before login**

If a custom OAuth deployment was configured, or managed settings forced login through a gateway, the period between startup and login was also covered: Claude Code 2.1.247 (August 26, 2026) kept analytics off from the start rather than waiting for login. The forced-gateway case was revised two days later in 2.1.251, where forced gateway login alone no longer disabled analytics before sign-in, though signing in to the gateway or setting `DISABLE_TELEMETRY` kept analytics off.